**Q: I'm new to Anthropic's Small Business plugin. What kind of request is the content-strategy skill for, and will it start making posts on its own?**

The skill is meant for moments when a small business owner asks what to post, wants a content plan, asks what's selling, or asks what to promote this month. Questions like "what should I post this month?" or "what's my content plan?" are typical. Claude then builds a 30-day content brief from your sales data. That brief doesn't move forward automatically: the skill has Claude get your approval before the brief feeds into `social-content-engine`, the skill that handles asset generation. Until you approve, the brief stays a set of recommendations for you to review.